# How to check a run of the Managed Agents issue-to-PR cookbook

`CMA_orchestrate_issue_to_pr.py` is a Claude Managed Agents cookbook in the anthropics/claude-cookbooks repository. An agent works through a mocked maintainer workflow, aiming to turn an issue into a merged pull request. This guide covers how to tell whether a run ended well.

**Find the state.** The workflow's `gh` subcommands are faked by a bash script called `gh-mock`, which covers the ones the exercise needs and keeps its state in `.gh-state/`. The file that records the outcome is `.gh-state/pr_101.json`.

**Look for three signs.** After a healthy run, that file shows all of these:

- `state: merged`
- `ci/test: pass`
- an `APPROVED` review

**If a sign is missing, consider the planted setbacks.** The mock deliberately contains two recovery points, both tied to the buggy `slugify()` function that the agent is fixing.

1. An incomplete first fix fails continuous integration (CI) and produces a pytest traceback. A run that ends healthy has moved past any such failure, since `ci/test: pass` appears in the final state.
2. The mock reviewer-bot blocks the merge when `slugify()` lacks a docstring, the documentation string inside a Python function. A healthy run finishes with the review at `APPROVED` and the pull request at `state: merged`.

A CI failure or a blocked merge in the middle of a run is consistent with the design of the mock, because both were planted. The final contents of `.gh-state/pr_101.json` are what mark the run as healthy.